**Q: My understanding is that if our copy offers a free trial that rolls into a paid plan, claude-for-legal's marketing-claims-review skill looks at consent rules and not only at whether the claims are true. Do I have that right?**

You do. Free trial, auto-renewal and negative option offers together form one of the skill's four "disclosure overlays," meaning fact patterns that put copy inside an additional disclosure regime. For these offers, the skill tells Claude to research the current conspicuousness and consent requirements for auto-conversion terms, such as the term under which your trial rolls into the paid plan. It doesn't state those requirements itself. Claude is directed to find what is currently operative in the applicable jurisdictions and verify it, since such regimes are updated frequently.